Sign-in on a live Sign in with Claude OAuth app (beta) can shrink to test users only after the app is changed. One cause is a homepage hostname that resembles or contains `anthropic` or `claude`. Another is a refusal: Anthropic reviewed the edit and declined it. The third is elapsed time, where the change is still unapproved at the end of the waiting period. An additional edit in the Claude Console buys no extra time, because it doesn't restart that period of 14 days.